Anthropic's guide "Best practices for computer and browser use with Claude" (May 13, 2026) notes that some failures are not about click accuracy at all. Certain dropdown menus may invoke system-level UI that the browser viewport doesn't capture, so a Claude 4.6 family or Opus 4.7 model appears to fail the task when it simply cannot see the menu. In such cases the guide says the model should use JavaScript execution, keyboard navigation or direct document object model (DOM) manipulation instead of clicking.